Valuing a used car takes an agent through many listings on the web and some number crunching with code execution. Its developer added a single follow-up request for interrupted jobs, yet the hardest valuations still end unfinished.

A single follow-up is not enough, because the continuation can pause too. The Claude Messages API returns `stop_reason: "pause_turn"` when the server-side loop running server tools reaches its iteration limit, and the default of 10 iterations applies to each request.

Any agent loop that uses server tools should handle `pause_turn`, and a robust one copes with repeated pauses. After each pause, the loop sends the response's `content` back unchanged as an `assistant` message, with the same `tools` and no user message after it. When the response includes a `container`, the loop returns its ID so that files survive. Requests enabling Resumable Messages (beta) continue by resumption token instead.